Some IP clause problems should stop a signature until they are fixed: an exclusive grant that was meant to be non-exclusive, an unlimited license that was meant to be narrow, or an assignment gap in a document that should have an assignment. Others call for a strong push, with escalation if the counterparty holds firm: a narrow indemnity, ambiguous scope, no further assurances, or no moral rights waiver in a moral rights jurisdiction. The first group is 🔴 Critical and the second 🟠 High in `ip-clause-review`, a skill from Anthropic's claude-for-legal `ip-legal` plugin.